# Design note: automated retirement of deployment bots

**Goal.** Our teardown job should archive the service account of a pipeline that we have shut down, using the Claude API's beta Archive Service Account endpoint (`POST /v1/organizations/service_accounts/{service_account_id}/archive`).

**What we are retiring.** In the Claude API, a service account is a non-human identity with a name, defined inside our organization. It is identity alone. Authorization sits on the federation rules that reference it. Those references set the order of work, because the API answers 400 while a live (non-archived) rule targets the account. The job deals with the rules first, by archiving them or pointing them at another service account.

**Credentials.** The call needs an OAuth access token carrying the `org:admin` scope, and Admin API keys are refused. Two sources exist for such a token. We plan to use a workload identity federation (WIF) rule for the unattended job, and an engineer running the teardown by hand will use `ant auth login --scope org:admin`.

**Retries.** If the job loses a response, it repeats the request. Re-archiving returns the account with its original `archived_at`, so a second attempt reports the same archive time as the first.

**What we record.** A successful call returns HTTP 200 and a `BetaServiceAccount` object. The job summary prints these fields from it:

- Identity: `id` (for example `svac_01SDCCSbTxrXDpWc1phhtcfK`), `name` (for example `ci-deploy-bot`), `description`, `type` (`service_account`) and `organization_role` (for example `admin`).
- Timestamps: `created_at`, `updated_at` and `archived_at`.
- Actors: `created_by_actor_id`, `updated_by_actor_id` and `archived_by_actor_id`.